Pylon's integration for Claude, which is listed in the Claude Marketplace and gives access to Pylon's customer support platform, provides ten tools. The listing gives them in alphabetical order:

- `create_issue`
- `get_account`
- `get_contact`
- `get_issue`
- `get_issue_messages`
- `get_user`
- `search_accounts`
- `search_issues`
- `update_account`
- `update_issue`

Each name begins with one of four verbs (create, get, search, or update), followed by the kind of record involved.